The SIL Open Font License 1.1 makes its grant of permission free of charge and extends it to any person who obtains a copy of the Font Software, meaning the files released under the license. That person may use, study, copy, merge, embed, modify, redistribute and sell both modified and unmodified copies. The grant is subject to five conditions. Anthropic's anthropics/skills repository reproduces this license in THIRD_PARTY_NOTICES.md for the fonts it lists.